The "[Retiring] Intuit QuickBooks" connector for Claude is described in its listing as turning a business's financial data into clear, decision-ready insights and also taking action on that data. On the analysis side, it covers profitability, cash flow and balance sheet health. It also benchmarks the business's performance against similar businesses in the same industry and region. The connector will stop working in January 2027.